**Q: I've quoted jobs for years, and my rule is that an assumption only protects me if the customer sees it in writing. Does the proposal-builder skill in Anthropic's Small Business plugin follow the same rule?**

Yes. The skill's gotchas file says an assumption that the owner knows about but the customer never saw is not protection, because it becomes the owner's problem the moment it turns out wrong. The assumption belongs in the customer-visible text with its consequence named. For a job priced on ladder access, the file gives this wording:

```
This price assumes roof access by the existing ladder. If a crane or lift is
required, add USD 1,800.
```

Written this way, the file says, a dispute is converted into a pre-agreed change order.